"How to control costs and show ROI for Claude Code on Google Cloud", an on-demand webinar on claude.com, lists showing return on investment (ROI) among the things viewers will learn. Its method is to connect usage data for Claude Code on Google Cloud to productivity signals. The webinar gives three examples of such signals: commits, pull requests and cost per commit.